A vendor of warehouse software deploys into whichever cloud each customer already uses. One customer is on AWS, another on Google Cloud, a third on Microsoft's stack. The team wants packing slips converted to JSON of a fixed shape, and needs to know whether that capability exists everywhere before committing to it.

The feature is structured outputs, which make Claude's response follow a JSON schema sent with the request. Its status is stable on each of these platforms:

- Claude API
- Amazon Bedrock
- Amazon Bedrock (bedrock-runtime)
- Claude Platform on AWS
- Claude Models on Google Cloud (Anthropic managed)
- Claude Models on Google Cloud (Google managed)
- Microsoft Foundry

The team can therefore plan the packing-slip extraction around structured outputs for all three customers, choosing a model that supports the feature, such as `claude-opus-5-6`, and confirming that the model is offered on that customer's platform.